A managed policy on Claude Platform on AWS that carries the `List*` wildcard includes the permission for `GET /v1/compliance/activities`, which reads the organization-wide audit log known as the Compliance API's Activity Feed. In a custom IAM statement, the resource must be written as `Resource: "*"`, because the permission applies to the account and a workspace ARN changes nothing. The action in question is `aws-external-anthropic:ListComplianceActivities`.